A museum's events coordinator keeps schedules, vendor notes and planning documents in folders on his laptop. He does not write code, and he wonders whether any AI tool can work with those files and finish a job without being steered through every step. Claude Cowork is described by Anthropic in those terms: a user gives Claude access to local files and lets it complete tasks autonomously. Anthropic frames Claude Cowork as "Agentic capabilities for non-technical knowledge work," where agentic refers to Claude carrying tasks through on its own. Both parts of the coordinator's question are covered. The material Claude works with can be his own local files, and the intended work is knowledge work done by people without a technical background.